During a support call about a university enrollment form, a student reloads the page, and the portal's developer wants the shared session to pick up again instead of starting over. The Zoom Cobrowse SDK supports auto-reconnect after a customer refresh. As the zoom-cobrowse-sdk skill in the partner-built Zoom plugin (anthropics/knowledge-work-plugins) shows, the `init` callback reads `session.getSessionInfo()`. If `sessionStatus` is `'session_recoverable'`, it calls `session.join()` to rejoin the previous session; otherwise it starts a new one.

```javascript
ZoomCobrowseSDK.init(settings, function({ success, session, error }) {
  if (success) {
    const sessionInfo = session.getSessionInfo();
    if (sessionInfo.sessionStatus === 'session_recoverable') {
      session.join();
    } else {
      session.start({ sdkToken });
    }
  }
});
```

The recovery window is 2 minutes, and after that the session ends. Refresh reconnection also needs third-party cookies enabled in the student's browser.